**Wasn't Tome a slide-making tool originally?**

Yes. Tome began as a presentation software company, and its product was an alternative to PowerPoint and Google Slides. When generative AI emerged, Tome added AI features to the product, one of which was generating slideshows automatically. Anthropic's customer case study on Tome says that these features drove strong user growth. The case study covers this history as background to its main subject, an AI sales assistant for which Tome uses Claude to research target accounts.